**Q: Longtime vim user here. My fingers hit `jj` to leave INSERT mode. Can Claude Code do that, and can I commit it to our repo's settings?**

The mapping is supported, but it can't be set through the repo's files. The Claude Code setting `vimInsertModeRemaps` maps a two-key INSERT-mode sequence, such as `jj`, to Escape.

Its scope is limited to user or managed settings. Add it to your user file, `~/.claude/settings.json`, or have it included in the managed settings your organization deploys. The project file `.claude/settings.json` and the local file `.claude/settings.local.json` are both outside the scope of `vimInsertModeRemaps`.